**How to turn on auto mode for a custom tool in Claude Managed Agents**

Auto mode, in beta for custom tools in Claude Managed Agents, has the server evaluate each call to a tool. Your app still runs the tool, so the setup involves both the tool's definition and the code that executes calls.

1. **Update your SDK first.** The tool runners and environment workers in the latest SDKs check the server's verdict for you. Older ones can run calls that the server denied, so this step comes before the policy change.

2. **Set the policy in the tool's definition.** Custom tools default to `always_allow`. To switch one to auto mode, add this to its definition:

   ```json
   "permission_policy": {"type": "auto"}
   ```

3. **Check the verdict before running a call.** Each `agent.custom_tool_use` event carries `evaluated_permission`, which holds the result of the server's check. Read it first, on every such event. If you use a tool runner or environment worker from one of the latest SDKs, it performs this check. If your own code executes the calls, that code has to perform it.

4. **Act on the value.**
   - On `allow`, run the call.
   - On `ask`, ask for approval.
   - On `deny`, skip the call.

A `deny` verdict takes effect when the code that executes tools honors it, which is the reason for both step 1 and step 3.